**Q: If I mark my MCP tool read-only, Claude never asks the user for approval, and if I mark it destructive it always asks. Right?**

That's stronger than what the annotations guarantee. Claude can use `readOnlyHint: true` (for read-only tools) and `destructiveHint: true` (for tools that modify or delete data) to decide when to ask the user for confirmation. A read-only tool can run without per-call confirmation, and a destructive tool can require it.

Whether either happens can depend on three other things: the user's settings, the organization's settings, and the conversation's permission setting. The applicable hint is required on every tool in a connector submitted to Anthropic's directory, but the hint alone doesn't determine the confirmation behavior a particular user sees.